The `--dangerously-load-development-channels` flag lets Claude Code load a custom channel for local testing. It is needed because custom channels, the MCP servers that developers build to push events into a session, aren't on the approved allowlist during the research preview. For a server named `webhook` in the MCP config:

```bash
claude --dangerously-load-development-channels server:webhook
```

Team and Enterprise organizations must explicitly enable channels.